# Budget Memo: Speeding Up the Parts Lookup Agent

**Request.** Technicians wait too long for our Claude API agent to name a replacement part. The team asked for funds to use fast mode, which produces output faster for a higher price. I recommend a staged test first.

**Stage one: changes that add no cost.** The agent currently narrates its search before naming the part. Two fixes are available. We can describe the answer's form in the prompt and include a sample, or we can give the agent a tool for submitting its final answer, with the tool's schema serving as the output. The tool is the tightest shape an agent can have. Either shape could squeeze out something technicians need, such as a fitting caution, so it has to be validated on the eval, our scored set of past lookups.

**Stage two: fast mode on our traffic.** Its benefit has to be measured on our own workload. Its spend counts against the cost limit for this service. When results are reported, the stage one gains appear next to the fast mode numbers, so the decision rests on what the money adds.

**A risk to plan for.** Fast mode requests can be rate-limited with a 429, and the natural response is to resend at standard speed. If the two speeds do not share cached prefixes (the stored beginnings of prompts that the prompt cache reuses), that resend also starts from a cold cache, on top of the slower output. Engineering will read the rate-limit and cache-sharing terms in the Fast Mode documentation and write the 429 handling to match before the trial begins.